Priya develops a host application for translators, who sometimes attach whole manuscripts by accident. She would like to show how large each document is, and roughly how much of the model's context window it would take, before anyone reads it in.

The field she needs is `size` on a Model Context Protocol (MCP) `Resource`, the 2026-07-28 schema's type for a known item that a server can read. It is a number giving the size of the raw content in bytes, measured before base64 encoding or any tokenization. Hosts can use it to display file sizes and to estimate context window usage.

```json
{
  "uri": "file:///books/chapter1.txt",
  "name": "chapter1.txt",
  "size": 48213
}
```

Since `size` counts bytes, not tokens, it supports only an estimate. It is also optional and given only if known, so Priya's interface must cope when it is absent.